**Binder Gauntlet's Route B on Slurm: setup**

The Slurm variant of Binder Gauntlet's Route B, which runs binder design GPU steps as batch jobs, places Claude Code on a login node. Its working folder lies on the filesystem that the compute nodes share, so inputs and outputs are already in place and nothing is copied. The design tools are installed in an environment or container that the compute nodes can activate. Three items go into `TOOLS.md`: the partition, the extra `sbatch` options and the activation line.